**None of my tools are `always_ask`, so why did a call pause?**

*I use `auto` in a Claude Managed Agents (beta) session with dynamic workflow runs and believed that meant no confirmations. My loop only answers custom tool calls marked `allow`, and now it hangs.*

`always_ask` is one of two ways a tool call pauses for confirmation. The other is `auto` when it makes no determination. A paused call carries `evaluated_permission` `ask`, and a loop that answers only allowed custom tool calls never responds to it, so the call waits indefinitely.

Add a branch that answers each `agent.tool_use`, `agent.mcp_tool_use` or `agent.custom_tool_use` marked `ask`. It should deny when nobody is attending, and it must not allow every call.